Ingrid reopens a Go prototype that her agricultural-data startup shelved in May 2025, pinned at version 1.0.0 of its Claude client. It can search the web, but the new plan calls for uploading files, running code and connecting to outside tool servers, none of which she can find in the library.

The dates of the Anthropic Go SDK (anthropic-sdk-go) releases explain this. Web search had been added in 0.2.0-beta.4 (2025-05-18), so 1.0.0 came after it. Claude 4 models, the Files API, the code execution tool and the MCP connector (for Model Context Protocol servers) arrived in versions 1.1.0 and 1.2.0, both dated 2025-05-22.

She needs to upgrade past 1.0.0 for those four. Later releases affect her plan too: 1.36.0 (2026-04-14) marked Sonnet and Opus 4 as deprecated, and 1.65.0 (2026-08-19) made the Files API generally available.